**Letter to a product manager: the blank pause before Claude answers**

Dear Marguerite,

You asked whether we can remove the pause in our recipe assistant, which runs on the Claude API, by changing how the model's thinking is displayed. That setting will not remove it, for the reasons below.

When the model thinks before replying, the first output a user can work with comes only after the thinking has ended. This holds under every display setting. A display setting can even push the first text later, so a change there has to be timed like any other change.

Hiding the thinking also leaves the amount of generation unchanged. In the rough breakdown of a task's duration, generation time equals output tokens ÷ output speed, and thinking tokens count as output whether or not anyone sees them. That term gets smaller in two ways: the model produces fewer tokens, or the tokens arrive faster.

Your note also asked us to "fix TTFT", and the term needs pinning down. TTFT stands for time to first token. Anthropic's latency guidance uses it for the first token of any kind, thinking included. Plenty of people use the same letters for the first output that follows the thinking, which the guidance calls time to first visible output. The second figure can trail the first by many seconds, and it is the one that matches the pause you described.

Before our next meeting I will read our timing code and logs to see which of the two our dashboard has been reporting, and I will label the chart accordingly.

Regards,
Tomasz